No one at a two-person board-game publisher wants to maintain a server just so an autonomous assistant has somewhere to crunch playtest spreadsheets. Their cousin company, a print shop, feels the opposite way, since it owns machines that sit idle overnight. Claude Managed Agents (beta) serves both preferences through the environment, which is the configuration for where sessions run. A session is a running agent instance performing a specific task. The publisher configures an environment that uses a cloud sandbox managed by Anthropic. The print shop configures one that uses a self-hosted sandbox on its own infrastructure. In each case the decision belongs to the environment and not to the agent, which covers the model, system prompt, tools, MCP servers and skills.